**I'm writing a test fixture for our Claude Managed Agents webhook endpoint. Which keys sit at the outermost level of the JSON?**

There are four. Every webhook that Anthropic POSTs about a Managed Agents resource is a JSON envelope holding `type` (the string `"event"`), `id` (the event ID), `created_at` (a timestamp for when the event occurred), and a `data` object that names the specific event and the resource involved. A fixture for a session going idle looks like this:

```json
{
  "type": "event",
  "id": "whe_9d5c1f7e...",
  "created_at": "2026-03-18T14:05:22Z",
  "data": {
    "type": "session.status_idled",
    "id": "session_01XYZ...",
    "session_id": "session_01XYZ...",
    "organization_id": "8a3d2f1e-...",
    "workspace_id": "c7b0e4d9-..."
  }
}
```

Payloads are thin, carrying only the event type and resource IDs, so your fixture needs no session state. The real handler fetches the resource to learn its current state.